Every Friday, the operations lead at an architecture studio asks colleagues to note in a spreadsheet which Claude projects they started and which files they uploaded, and the sheet is never complete. The studio's developer wants a weekly recap that fills itself in.

Claude Platform already keeps this record in the Compliance API Activity Feed. The feed captures six kinds of activity across the organization: authentication, chat, file, project, administrative, and platform. One endpoint serves all of them:

```text
GET https://api.anthropic.com/v1/compliance/activities
```

Results arrive in reverse chronological order, so the most recent event is first in the list and the recap job reads backward through the week. The Compliance API must be enabled for the organization, and the key making the call needs the `read:compliance_activities` scope.